**Q: What order does the Zoom plugin's React Native Meeting SDK preflight go in?**

The 5-Minute Preflight Runbook for Meeting SDK React Native, part of the partner-built Zoom plugin for Claude, has eight numbered steps. The first five are confirmations:

1. The integration surface.
2. The required credentials.
3. The lifecycle order.
4. Event and state handling.
5. Cleanup and upgrade posture.

After those come three more steps. Step 6 is a set of quick probes, which are brief tests that initialization, joining and media controls work. Step 7 is a fast decision tree that maps symptoms to likely causes. Step 8 lists source checkpoints, meaning the official Zoom docs and the raw docs kept in the repository.